**Evaluating Claude offline: the anatomy of an eval**

Improving Claude's accuracy on a task is empirical work, done through continuous improvement. The Claude Cookbook recipe "Building evals" (published March 3, 2024) calls a good offline evaluation system critical for two purposes. One is learning whether a prompt edit made the model perform better on a key metric. The other is gauging whether the model is good enough to launch into production.

An evaluation, or eval, typically has four parts:

1. The **input prompt** is what is fed to the model, which generates a completion from it. Often the eval's input column holds variable inputs, and these are inserted into a prompt template at test time.
2. The **output** is what comes back when the input prompt is run through the model being evaluated.
3. The **golden answer** is what the output is compared against.
4. The **score** represents how the model did on the question, and a grading method produces it.

A golden answer can play either of two roles. It may be a mandatory exact match that the output has to reproduce. It may instead be an example of a perfect answer, which gives a grader a point of comparison to base the score on. A question with a single numeric answer suits the first role, while a free-form question suits the second.

Three grading methods are common. Code-based grading checks outputs with ordinary code. Human grading has a person assign the score. Model-based grading asks Claude to do the scoring through a grader prompt.